**Briefing: Ads Reporting & Optimization - Automations.app**

Ads Reporting & Optimization - Automations.app is a plugin in the Claude marketplace. Its maker is Automations.app, and it is listed under two categories, Marketing and Finances.

**What it contains.** The listing describes the plugin as "18 read-only skills for cross-channel ads reporting, KPI normalization, pacing, creative and conversion diagnosis, attribution, and optimization recommendations." KPI stands for key performance indicator. Each skill has its own name and a short description that tells Claude how to approach a particular advertising task.

**Developer tier.** The plugin's developer tier is Verified. In the Claude marketplace, Verified plugins come from developers whose identity Anthropic has verified.

**Reporting across channels.** One of the 18 skills is `ads-cross-channel-scorecard`, meant for cases where building a cross-channel scorecard is the primary task. Its instruction has two parts: use deduplicated comparable spend, and add outcomes that are labeled by their source.

**Approvals.** Another skill, `ads-change-approval`, applies when action approval and monitoring is the primary task. Its description opens with two words, "Draft only." That limit sits alongside the description of the whole set of skills as read-only.

**Summary of the listing**

- Name: Ads Reporting & Optimization - Automations.app
- Made by: Automations.app
- Developer tier: Verified
- Categories: Marketing, Finances
- Contents: 18 read-only skills